Nothing removes the transcript of a Claude Managed Agents (beta) session except your deleting it, since the platform treats sessions as stateful resources. For the same feature, zero data retention, known as ZDR, is unavailable in general. Only one configuration is carved out of that rule, and it needs both conditions at once: the Managed Agents deployment is self-hosted, and it is under Legacy ZDR.